A developer writing a tutorial builds the same trail-recommendation demo twice, once with single requests to Claude and once as a hosted agent session. Her draft has one footnote for both versions about how trace data is retained, and her editor asks whether one is accurate.

She needs two. OpenTelemetry API tracing on Claude Platform is eligible for zero data retention (ZDR), with restrictions that apply to Covered Models, but each span (trace record) has the same ZDR eligibility as the feature that produces it.

* **Messages API version:** `/v1/messages` is the applicable endpoint for tracing's ZDR eligibility.
* **Claude Managed Agents version:** Managed Agents isn't eligible for ZDR, so its spans aren't either.

After delivery, the data from both versions is held outside Anthropic by the service that was chosen, under that service's retention and access controls.